**Getting `credential_host_restricted` when adding a credential in Claude Tag. Why?**

Look for a block entry on that host. In the Claude Tag API (beta, Claude Enterprise organizations only), a block entry is a domain entry in a Bundle that refuses Claude's requests to a host. If any of your organization's Bundles blocks a host on port 443, adding a credential for that host returns `credential_host_restricted`. The block can be in a different Bundle from the one you're editing, and a default block entry matches every port, including 443.

Credentials that already exist follow the order of precedence: a channel's Bundles come ahead of its workspace's, and a block entry wins at the same level.